**Whiteboard, broadcast, real-time media stream and logger clients**

`getWhiteboardClient()`, `getBroadcastStreamingClient()`, `getRealTimeMediaStreamsClient()` and `getLoggerClient(options?)` are getters on the `VideoClient` singleton in the Zoom Video SDK for Web. The Zoom plugin's "Singleton Hierarchy: Navigation Guide" gives each returned client two methods. The first three offer a start and a stop call returning `ExecutedResult`, whereas the logger's two methods return `void`.

```
getWhiteboardClient() → WhiteboardClient
  startWhiteboard(options?), stopWhiteboard()
getBroadcastStreamingClient() → BroadcastStreamingClient
  startBroadcast(), stopBroadcast()
getRealTimeMediaStreamsClient() → RealTimeMediaStreamsClient
  startRealTimeMediaStream(), stopRealTimeMediaStream()
getLoggerClient(options?) → LoggerClient
  log(...), setLogLevel(level)
```